**Claude Code tells me to unset `ANTHROPIC_API_KEY` before using a cloud session. Shouldn't I replace it with a fresh key instead?**

Cloud sessions run on your claude.ai login, so the message asks you to remove the key. Your session was using that variable in place of the login, and the API didn't accept it when Claude Code requested your organization's policy. From v2.1.296, the message can name the credential:

```text
Cloud sessions aren't available: api.anthropic.com didn't accept this session's credentials when Claude Code asked for your organization's policy. Cloud sessions use your claude.ai login. ANTHROPIC_API_KEY is set, so this session is using API-key auth — unset it (or run in a shell without it) to use cloud sessions.
```

Unset the variable or switch to a shell that lacks it, then rerun your command.